Priya maintains an MCP server for a video studio. Its render tool hands back a handle, and clients check on it later. Her code reports every problem the same way, so a mistyped handle looks just like a render job whose request broke halfway through.

The MCP Tasks Extension, as designed in SEP-2663 (Final status, created 2026-04-27), defines two error reporting mechanisms. Protocol errors are standard JSON-RPC errors for protocol-level issues, such as an invalid `taskId` sent to `tasks/get`, the method clients use to poll a task. Task execution errors are errors in the underlying request's execution, and the server reports them through the task status.

Priya therefore answers the mistyped handle with a JSON-RPC error and reports the broken render through the task's status. SEP-2663 is a historical record of the accepted design, so the current MCP specification holds the authoritative requirements.